A site reliability engineer has a long history of past outages on record and little spare time to turn it into something an agent can use. Anthropic's CI team created a generalized on-call setup kit on GitHub to help teams get started with an agent similar to its own, which is built on Claude Tag. According to engineer Sachin Malhotra's August 18, 2026 article, the kit transforms a team's own incident history into triage playbooks. It leaves the team with a read-only Claude in its incident channel that diagnoses, escalates and learns. Before committing, the engineer can watch the kit run against a fictional team's history in about ten minutes. As for effort, Malhotra said that his team's own on-call setup took "hours, not days."